**I keep seeing the bash tool mentioned for Claude. What sorts of jobs is it actually meant for? I'm trying to decide whether it fits my project.**

The Claude API bash tool lets Claude request shell commands that your application runs in a persistent bash session, and it fits four broad kinds of work. In development workflows, it runs build commands, tests, and development tools. For system automation, it runs scripts, manages files, and automates tasks. Data processing covers working through files, running analysis scripts, and managing datasets. Environment setup means installing packages and configuring environments. If your project involves steps like these, such as installing a package and then running a script that uses it, the tool is a match.